Yoonseok Yang, co-founder of the AI teaching assistant company Pensive, said, "Claude models follow instructions better than other models." Anthropic's case study, which names Claude 3.5 Sonnet and Claude 3.7 Sonnet as models Pensive used, describes this instruction following as essential for maintaining academic integrity. It matters for enforcing educational policies, for example a rule that students must show their work before they receive help.